The tool runner in the Anthropic TypeScript SDK (`beta.messages.toolRunner`) handles a turn's actions from the beta browser toolset, `browser_toolset_20260801`, in sequence. It executes them in order and halts at the first browser action that fails or is refused, so the later browser actions of that turn do not run. The halt covers browser actions only: any other tools that the model called in the same turn are still executed.